**Hackathon tomorrow, never touched Claude Managed Agents. What's the least Terraform I can write and still hand something usable to my backend?**

Two resources and two outputs, using the beta `anthropics/anthropic` provider with its provider block already configured:

```hcl
resource "anthropic_beta_environment" "dev" {
  name   = "my-dev-env"
  config = { cloud = { networking = { limited = {} } } }
}

resource "anthropic_beta_agent" "assistant" {
  name  = "Coding Assistant"
  model = { id = "claude-opus-5-6" }
  tools = [{
    agent_toolset_20260401 = {
      default_config = { permission_policy = { auto = {} } }
    }
  }]
}

output "agent_id" { value = anthropic_beta_agent.assistant.id }
output "environment_id" { value = anthropic_beta_environment.dev.id }
```

Keep both outputs. Terraform doesn't create sessions, so your backend starts them and has to receive the agent and environment IDs. If the project doesn't already use Terraform, `ant apply` from the Anthropic CLI is the recommended way to manage these resources.